**Q: I'm rolling out Claude Desktop SSH remote sessions to a team that uses the system `ssh`. Should I do anything about server identities beforehand?**

Yes, get each host's key on record on the devices before anyone connects. When Claude Desktop uses the device's OpenSSH client, the host key checking is OpenSSH's own, so the preparation is standard: distribute your host keys to the devices, or distribute a host certificate authority. Without that step, a user who reaches a host with an unknown key is typically shown a fingerprint and asked whether to trust it. The certificate authority route helps only with the OpenSSH client. The app's built-in SSH client doesn't evaluate `@cert-authority` entries and needs a plain entry in `~/.ssh/known_hosts`.